**Fully quitting Claude for Desktop on each platform**

Claude for Desktop must be fully quit for Model Context Protocol (MCP) server configuration changes to take effect. The method depends on the operating system:

- **Windows:** right-click the Claude icon in the system tray, which may be inside the "hidden icons" menu, and select "Quit" or "Exit".
- **macOS:** press Cmd+Q or select "Quit Claude" from the menu bar.
- **Linux:** right-click the Claude icon in the system tray and select "Quit", or run this in a terminal:

```bash
pkill -f claude-desktop
```